Giving Claude the tools of a remote Model Context Protocol (MCP) server in the Messages API is done request by request. Each call describes the server and also includes a `tools` entry that refers to it. With the beta MCP connector, the description goes in the `mcp_servers` array, and the `tools` entry has the type `mcp_toolset`. If the server is defined with `"name": "example-mcp"`, its matching entry is `{"type": "mcp_toolset", "mcp_server_name": "example-mcp"}`.